The address of a webhook endpoint stays outside your own key's protection: Anthropic doesn't use that key to encrypt `url`, or any field beyond three specific values. Those three are the endpoint's `name`, its `description`, and its signing secret. This applies to organization webhooks (beta, Claude API) when the default workspace, where the endpoints are stored, uses a customer-managed encryption key.